**"Replay whatever went out last" meets a very long novel**

Fantasy authors use a worldbuilding assistant for hours, so the app periodically asks Claude to compact the long conversation. Its idle timer resends the most recent outgoing call, whatever it was, and a few of those resends fail.

The timer sends keep-alive requests: the previous Messages API request with `max_tokens` set to 0 and `stream` removed, which renews the 5-minute prompt cache. The failures are the cases where the latest call was a compaction-on-demand request. Such a request carries the top-level `compaction` parameter, and a `max_tokens: 0` request with that parameter is rejected.

The timer should check the saved body first and never re-send a compaction request as a keep-alive request. The same check can cover the other rejected cases: `thinking.type: "enabled"`, structured outputs, and a forced tool choice.